A chess-coaching site needs a cutover checklist. Its game-review agent's workers serve Anthropic's hosted Managed Agents service today and should serve the site's self-hosted Claude Managed Agents server next. The same workers can switch in three steps.

1. Give the process that polls for work the three values that the admin CLI, `cma-server-admin`, printed as `export` lines: `ANTHROPIC_BASE_URL`, `ANTHROPIC_ENVIRONMENT_ID`, and `ANTHROPIC_ENVIRONMENT_KEY`.
2. Start that process with `histchars` empty, `HISTFILE=/dev/null`, and `INPUTRC` naming a file that turns off completion.
3. Apply the production changes: one container per session running `ant beta:worker run`, the work item's secret through `ANTHROPIC_WORK_SECRET_FILE`, a server address that the container can reach, and the latest SDK version for SDK workers. Check each session's image for the required packages, shell settings, and scripts.

The polling process receives the environment key. Session containers do not, because it opens every session in the environment.